**Two Engineers Discuss the Model for a Claude Customer Service Agent**

**Mara:** Our insurance chat gets simple questions and hard ones. Which Claude model goes in first?

**Dev:** Claude Opus 5.6. Choosing a model for support chat means trading among cost, accuracy and response time, and Opus 5.6 balances the three.

**Mara:** What about a customer who asks about electric vehicle coverage, changes their answers, requests a quote and then follows up for a dozen turns?

**Dev:** That is within its range. Claude Opus 5.6 suits even the most complex support scenarios, where deep reasoning has to hold across a long, multistep conversation.

**Mara:** Suppose testers say the replies drag. I would swap models right away.

**Dev:** Try the smaller change before that one. The effort level is a setting you can lower to get faster replies, so reduce it and measure again.

**Mara:** Our bot also uses retrieval-augmented generation, RAG, to bring policy information into its context. It calls a quote tool too, and the prompt is long.

**Dev:** Those are the three things that can keep replies too slow after effort has come down: RAG, tool use and long prompts. If that happens, try Claude Haiku 5.5.

**Mara:** At which setting?

**Dev:** Claude Haiku 5.5 is fastest at `low` effort, and that level suits chat and short tool tasks.

**Mara:** Then my plan has three entries. We launch testing on Claude Opus 5.6, we lower effort if customers are waiting, and we trial Claude Haiku 5.5 at `low` if they are still waiting after that.